**Before I describe our chat export to my manager as complete, what does it leave out when Claude moves the work to the cloud?**

Three things. When a claude.ai chat continues in a session in the cloud, the Claude Enterprise Compliance API returns it as one chat, and Get chat messages shows Claude's work as `tool_use` and `tool_result` blocks. It does not return everything that occurs in the session:

1. **Files Claude does not give the user.** These stay in the session, and no endpoint downloads them.
2. **A subagent's own tool calls.** The chat holds the delegation, its result, and the files and artifacts the subagent creates or sends. Its other calls are in the remote session transcript.
3. **Attempted network connections.** No endpoint lists them; network activity is visible only through returned tool calls and results.